At an architecture practice, Olena wants her agent to load skills from cloud storage. A colleague hands her an access point alias and suggests pointing at the top of the bucket.

Neither suggestion fits the Anthropic Terraform provider's `anthropic_beta_bedrock_agent` resource, which defines a Managed Agents agent on Amazon Bedrock. In `skills.s3_mount`, the `s3_uri` field identifies the S3 folder in the form `s3://bucket/folder/`, and it needs one or more folder names after the bucket. The bucket must be a general purpose bucket, given by its own name and not by an access point alias. The URI can be up to 1024 characters, measured with any `{session_id}` template variable filled in. Olena asks for the bucket's real name and adds folders:

```terraform
s3_uri = "s3://practice-agent-files/skills/drafting/"
```